**My log-analysis agent pulls in dozens of files per task, and the early ones are irrelevant by the end. Can the API drop them for me?**

Yes, with the `clear_tool_uses_20250919` strategy of context editing, a beta feature of the Claude API. Once the conversation context grows beyond the threshold you configure, the API automatically clears the oldest tool results, in chronological order. It is built for agentic workflows with heavy tool use, where older results such as file contents or search results are no longer needed after Claude has processed them.

The minimal setup in the Python SDK names only the strategy type and leaves other options at their defaults. Pass these arguments to `client.beta.messages.create`:

```python
betas=["context-management-2025-06-27"],
context_management={"edits": [{"type": "clear_tool_uses_20250919"}]},
```